The standalone Claude Code CLI doubles as a diagnostic tool for the Claude Code VS Code extension. If Claude doesn't respond to a prompt in the extension, install the CLI and start it in your terminal:

```bash
claude
```

Running it there lets you look for a more detailed error message. Once you have checked, report the problem.